A freelance programmer wants each new participant's camera to appear the moment they enter the room, so he requests their picture as soon as they arrive. The request fails with error 2.

In the Zoom Video SDK for Windows, `subscribeWithView` returning error 2 means the video was not ready at the time of subscribing. The Zoom plugin's troubleshooting guide in Anthropic's knowledge-work-plugins repository says to subscribe in `onUserVideoStatusChanged`, not `onUserJoin`, and to do so only for users whose video is on:

```cpp
void onUserVideoStatusChanged(..., userList) override {
    for (auto user : userList) {
        if (user->GetVideoPipe()->getVideoStatus().isOn) {
            user->GetVideoCanvas()->subscribeWithView(hwnd, ...);
        }
    }
}
```

The `isOn` check makes the code wait until video is available. The guide's checklist describes the underlying mistake as subscribing too early.